**Q: We want our launcher's Mac sandbox to be as tight as possible. What's the smallest set of writable paths and network connections that Claude Desktop Code sessions can live with?**

For a corporate launcher that starts Claude Code for Claude Desktop on 3P in its own macOS sandbox, the minimum write access covers:

- the project folder
- `~/.claude`
- `~/.claude.json`, along with its `.lock` and `.tmp.*` files
- `$TMPDIR`
- `/private/tmp/claude-<uid>/`
- `/private/tmp/claude-*-cwd`

Two connections are required as well. One goes to your gateway. The other goes to `/private/var/run/mDNSResponder`, which is used to look up the gateway's name. Add all of these on top of Apple's `bsd.sb` profile and `process-fork`.